Finding a particular order, checking where a delivery stands, reading through a tracking timeline, or noticing shipments with exceptions can all be done by chatting with Claude once AfterShip data is connected. Searching across shipments works the same way. These shipment lookups are among the abilities that the Claude marketplace listing gives for the AfterShip Post-Purchase plugin.